**Console spans for a Python worker and a C# API**

A team maintains a Python worker and a C# API, neither instrumented with OpenTelemetry, and wants both to print spans for Claude requests. The worker gets `pip install opentelemetry-sdk`, and the API gets `dotnet add package OpenTelemetry.Exporter.Console`. Since the spans are emitted by the Anthropic SDK, each project also needs its latest version:

```bash
# Python
pip install --upgrade anthropic
# C#
dotnet add package Anthropic
```